Anthropic's `k12-check-for-understanding` skill sets a discrimination requirement for math checks: at least one item must let a student reach the correct answer by a faulty method, or expose partial understanding in a "correct" response. It also requires every item to reveal thinking and not just correctness. In multiple-choice items, each distractor (wrong choice) maps to a named error. In constructed-response items, the prompt explicitly asks for the explanation, justification or work, as in "How do you know?" at grade 3 or "Explain how you decided" at grade 6.